**What happens to ongoing chats when my Claude Agent SDK container restarts? I'd hate for users to lose their history after a redeploy.**

With the docker-compose setup in the Claude Cookbook recipe "Hosting your agent", transcripts survive a restart. Compose mounts the `./sessions` directory at `/data` inside the container, and `/data` is where the session transcripts live.

A second piece of state is stored there too. The recipe's Python server, `hosting/server.py`, maps each caller's `session_id` to the session ID that the Claude Agent SDK generated, and it uses that map to pass the right value to `resume=` on follow-ups. The map is persisted next to the transcripts under `/data`, so the single mount covers both.